**Refreshing the visual results after a prompt change**

A developer has edited a system prompt, rerun the eval and wants an up-to-date HTML view of the results. In the claude-api skill's `/claude-api hillclimb` loop, that refresh happens once per round: a script run with `node` or `bun` is pointed at `.claude/hillclimb/<flow>/`. If the full viewer, `shared/evals/report/build-report.mjs`, is missing from disk, the fallback is `shared/evals/report/build-report-lite.mjs`. Those two paths start from the claude-api skill's base directory.

```bash
bun shared/evals/report/build-report-lite.mjs .claude/hillclimb/<flow>/
```